**Q: Quick check: when I stream a WAV file into a Zoom meeting through a virtual mic, I skip the start of the file, yes?**

Yes. The Zoom plugin's guide for the Windows Meeting SDK describes a WAV file as two parts: a 44-byte RIFF header, followed by the audio data as 16-bit signed PCM samples. Only the samples go to the virtual microphone, which is the custom audio source that stands in for a real mic. The guide's sample opens the file named in `audio_source_` in binary mode and seeks past the header before reading, noting that 44 bytes is the size for a standard WAV:

```cpp
std::ifstream file(audio_source_, std::ios::binary);
file.seekg(44, std::ios::beg);
```